Getting `tools_changed` does not require adding or removing a tool. Claude API cache diagnostics uses this type whenever the `tools` array differs between turns, and that includes a different order of the same tools or `input_schema` JSON that was serialized non-deterministically. To clear it, send an identical tool list on every turn in a fixed order, and serialize the schemas deterministically, for example by sorting keys.